**Decision guide: controlling Git pushes in Claude Code auto mode**

In auto mode, a classifier model decides whether Claude's actions run. Pick the case that fits.

**Is it an ordinary branch of the repository you're working in?** The push runs without a prompt, and that includes the default branch. Creating a pull request that matches what you asked for is also unprompted.

**Does the branch name signal a deploy or publication target?** A non-default branch such as `gh-pages` or `production` falls outside the default allowance. The classifier weighs that push on its own terms.

**Does the push or pull request hit the blocked list?** Secrets or sensitive data leaving the repository, or a pull request against a different repository or organization, lose the free pass. The content of every push is checked against the classifier's other rules, and the remote enforces its own branch protection regardless.

**Do you want a pause for now?** Say so: "don't push" or "wait until I review before deploying." The classifier blocks matching actions it reviews even where the defaults would permit them. The boundary holds until a later message of yours lifts it, and Claude deciding that your condition has been met doesn't count.

**Do you want to confirm each push or pull request?** Add `permissions.ask` rules. You stay in auto mode and get a human checkpoint. They match the command as written.

**Do you want pushes stopped outright?** `permissions.deny` rules block push commands as written, in every permission mode.

**Are you approving the same blocked step again and again?** An approval given in conversation is good for one destructive action, and a repeat can be blocked unless you made the approval standing. Put a routine pattern in `autoMode.allow`.